**Q: One of our ad rules applies only in New Jersey, but nothing in the creative says where it runs. How would Claude figure that out in the Cookbook moderation pipeline?**

Claude doesn't have to. The Claude Cookbook guide "Content policy enforcement with Claude" puts such facts in a context schema, a second and smaller schema for placement details that your platform already knows: where the ad runs, its channel, and whether the advertiser is managed or self-serve. Your code passes those values in when it asks for a verdict, and nothing is extracted for them. A rule's scope can then test the context, as in this condition from the guide's fictional ruleset:

```json
{"field": "state", "op": "eq", "value": "NJ"}
```

The separate extraction schema covers what can be read from the content itself.